Canceling a running custom tool call, whether a user asked for it or a time limit ran out, takes two steps in Claude Managed Agents with async tools, a beta feature. Your code halts the work first. It then reports an error whose text states that the call was stopped and whether the outcome is known. That report is a `user.custom_tool_result` event with its error flag set to `true`: `is_error`, spelled `IsError` in C# and Go and `isError` in Java and PHP.